**What SDK calls control deployments in Claude Managed Agents? I want to suspend one temporarily and look at its runs. My TypeScript code can't find `deployment_runs`.**

Deployments in the Managed Agents beta are controlled through `client.beta.deployments`, which has `create`, `update`, `pause`, `unpause`, `archive` and `run` in Python and TypeScript. Suspend one with `pause` and bring it back with `unpause`.

Runs are a separate resource with two read methods, `list` and `retrieve`. Its name depends on the language, which explains your lookup failure:

| Python | TypeScript |
| --- | --- |
| `client.beta.deployment_runs.list` | `client.beta.deploymentRuns.list` |
| `client.beta.deployment_runs.retrieve` | `client.beta.deploymentRuns.retrieve` |

The SDK adds `anthropic-beta: managed-agents-2026-04-01` to deployment and deployment run calls for you.